Venues use an event ticketing product to draft announcements with Claude. The developer's plan for telling Anthropic which venue a request belongs to is to forward the account number that the venue's kiosk app includes in each call.

Both halves of that plan need changing. The Claude API attributes a request through a user profile, one record per end customer, and expects the profile's `uprof_` ID rather than the product's own account number. It goes in this header on every request made for the venue:

```text
anthropic-user-profile-id: uprof_011CZkZCu8hGbp5mYRQgUmz9
```

The value must come from the backend's own record of the signed-in venue, never from something the kiosk sends. Otherwise one venue could send requests under another's user profile. Setting the ID in one shared place, such as a gateway or API client wrapper, keeps the lookup out of individual call sites.